# Design note: what changes when a Claude Code workflow script holds the plan

Claude Code can carry out a multi-step task with subagents (workers Claude spawns), skills (instructions Claude follows), agent teams (a lead agent supervising peer sessions), or dynamic workflows (scripts a runtime executes). Dynamic workflows are available on paid plans, where Pro requires turning them on in `/config`, and also through Anthropic API access, Amazon Bedrock, Google Cloud's Agent Platform, and Microsoft Foundry. This note compares the four on control, state, and interruption.

**Control.** The decision about what runs next belongs to Claude, turn by turn, when it uses subagents. With a skill the decision is still Claude's, made by following the prompt. In an agent team the lead agent makes it, turn by turn. A workflow hands that decision to the script, which contains the loop and the branching.

**State.** Intermediate results from subagents and skills accumulate in Claude's context window, while an agent team records them in a shared task list. A workflow stores them in script variables, which leaves Claude's context holding nothing but the final answer.

**Interruption.** Interrupting subagents or a skill restarts the turn. Teammates in an agent team continue running. A workflow is resumable in the same session.

**Quality.** With the plan expressed as code, a checking step can become a repeatable part of the run. A script can have independent agents adversarially review one another's findings before reporting them, or weigh several drafts of a plan against each other. The outcome is more trustworthy than what a single pass yields.